**We just got a harassment complaint. If I open it in the employment-legal plugin, which people and records will Claude suggest we look at?**

Claude will use the HR checklist in the internal-investigation skill of Anthropic's claude-for-legal employment-legal plugin, which applies to harassment, discrimination and retaliation matters. It calls for interviews of the complainant, the respondent and witnesses, with witnesses identified from the complainant's and respondent's accounts. The records include email and messaging of the parties over the relevant date range, the respondent's HR records (performance history, prior complaints, prior discipline), and any prior complaints against the respondent in the HR system. Comparator data, meaning how similar situations were handled, is also listed, as are calendar records for meetings or events mentioned in accounts. Policies, the org chart and Upjohn warning documentation complete the 11 items.